An employment lawyer at a biotech company is satisfied with most of an existing inquiry report. One late interview has arrived, and he worries that a refresh will discard earlier wording and hide what changed.

The internal-investigation skill in the employment-legal plugin of Anthropic's claude-for-legal repository addresses both worries when it updates an existing memo. After reporting what is new in the investigation log, Claude is told to ask: "Want me to update the full memo, or just the affected sections?" He can choose the narrower option.

The skill then tells Claude to apply the updates while preserving prior drafting. Each changed section carries a marker until the attorney reviews it:

```
[UPDATED: date]
```

The markers show him which sections need his review.